Priya, a backend engineer at a logistics company, has been getting good results from Claude Code and wants her teammates to see them. Her first idea was to build a small internal site for tips, but she suspects nobody would ever visit it.

The Claude Code champion kit, Anthropic's guide for engineers who help their team adopt Claude Code, advises against that plan. A champion should post wherever the team already reads. The goal is to place examples in the path of normal work, and creating a new destination does the opposite.

For Priya, that means dropping the site and using places her colleagues already open: the general engineering channel, pull-request descriptions that reviewers are reading anyway, standups or weekly written updates, and the existing team wiki.